A catering company has two Claude-powered pieces. A quote generator sends its own requests and reads the replies in application code. A supplier-research agent runs on a different Anthropic product made for agents. The developer wants both on Claude Haiku 5.5 and is about to apply one to-do list to each.

The Claude Haiku 5.5 migration checklist covers Messages API code, so it fits the quote generator. There, the developer changes the model ID to `claude-haiku-5-5` on the Claude API, replaces `thinking: {"type": "enabled", "budget_tokens": N}` with `{"type": "adaptive"}`, removes `temperature`, `top_p` and `top_k`, and works through the remaining items.

The research agent runs on Claude Managed Agents, which that checklist does not cover. Claude Managed Agents has its own steps for moving an agent to a new model, and the developer should follow those for the agent.